A message arrives from the AWS team: "Your key policy has a placeholder called `<ORGANIZATION_UUID>`. What goes there?" The developer of a sports-league scheduling assistant has an identifier starting with `org_` in his notes and is about to paste it back.

He should drop the prefix. For customer-managed encryption keys (CMEK) with AWS KMS, the key policy takes the Anthropic organization ID as the bare UUID, with no `org_` in front. There are two places to copy it from: the Organization settings page in the Claude Console at platform.claude.com/settings/organization, or the **Organization and access** page under **Organization settings** in claude.ai.

The value fills this condition in the policy, so whoever creates the key needs it in hand:

```json
"StringEquals": {
  "kms:EncryptionContext:anthropic:org_uuid": ["<ORGANIZATION_UUID>"]
}
```